**I've gone through my agent definition for Claude Managed Agents twice looking for the reasoning toggle. What am I missing?**

You aren't missing anything, because the toggle doesn't exist. Thinking, the step in which Claude reasons through a problem before answering, is always on in Managed Agents. The product chooses the thinking configuration for you, so the agent definition contains no `thinking` field to set, change or switch off. You may be remembering the Messages API, where `thinking` is a request parameter that takes values such as `{"type": "adaptive"}`. That parameter belongs to Messages API requests and has no counterpart in a Managed Agents agent definition.